A front-end lead, Samir, has an LLM look over each tool call once Claude Code has made it, flagging leftover debug statements. When the review objects, the turn ends, and Samir copies the complaint into his next message so Claude can fix the problem.

The copying is unnecessary. His review is a prompt hook (`type: "prompt"`) on `PostToolUse`, and the behavior he sees is the default: when the model returns `ok: false`, the turn ends and the reason appears in the chat as a warning line. With `continueOnBlock: true`, Claude Code instead feeds the reason back to Claude and continues the turn.

```json
{
  "hooks": {
    "PostToolUse": [
      {
        "hooks": [
          {
            "type": "prompt",
            "prompt": "No debug statements were added. $ARGUMENTS",
            "continueOnBlock": true
          }
        ]
      }
    ]
  }
}
```

The field defaults to `false`, so Samir has to set it explicitly.